A customer-managed encryption key (CMEK) is validated by attaching it to a workspace, after it is registered on `/v1/organizations/external_keys`, which also handles get, list, update, and delete. Workspaces are created, retrieved, listed, updated, and archived on `/v1/organizations/workspaces`. The Compliance API setting is read and changed through get and update on `/v1/organizations/compliance_settings`. Usage and costs come from `/v1/organizations/analytics/usage` and `/v1/organizations/analytics/cost`, the beta Usage and Cost Analytics API. Together with the telemetry destination endpoints, these make up the entire Admin API offering on Claude Platform on AWS.